A plant director wants one page per site that stays current, plus a view of open quality actions, instead of a fresh attachment every morning. In Anthropic's Claude for Manufacturing plugin, `daily-production-report`, when run as the morning pulse, publishes one **Operations Command Center** dashboard per site to her Claude artifact store on the first run. Every later run updates that same page with today's numbers and 14- and 30-day trends built from the days it has stored. The nonconformance report (NCR) and 8D skills keep a **Quality Register** dashboard the same way, listing every open corrective action with customer notification clocks first. Both dashboards are private until she shares them. A run says "updated" only when the publish actually returned, so that word tells her the page really changed.